To find out which telemetry variables in a project's settings files were ignored, or which ones turned telemetry off, a Claude Code user can read the startup notice, `/status` or `claude doctor`; all three listings were added in version 2.1.282. Some variables are ignored because, as of that same release, project and local settings disregard OpenTelemetry variables that switch export on, choose its endpoint or capture content. Named examples include `OTEL_LOG_*` and `CLAUDE_CODE_ENABLE_TELEMETRY`.